# The PagerDuty Endpoint Reference in claude-tag-plugins

Anthropic's `claude-tag-plugins` GitHub repository holds plugins that connect @claude to common SaaS services, one plugin per service. Its PagerDuty plugin includes a skill named `pagerduty-api`, and that skill carries an endpoint reference at `references/api.md`. The reference has thirteen parts: incidents, alerts, log entries, services and integrations, escalation policies, schedules and overrides, on-calls, users and contact methods, teams, priorities/tags/maintenance windows, business services and the status dashboard, analytics, and Events API v2.

Request setup, auth headers, the `pagerduty()` curl helper and the split between the REST API and Events v2 are explained in the skill's `SKILL.md`. The reference adds one authentication detail that `SKILL.md` omits: an OAuth user token is sent as `Authorization: Bearer <token>` instead of the `Token token=` form, and everything else is identical. For PagerDuty's official documentation it points to `https://developer.pagerduty.com/api-reference/`.

## Reading incidents

The first endpoint described is `GET /incidents`, which lists incidents. Its parameters fall into three groups.

- **Filters:** `statuses[]` (`triggered`, `acknowledged`, `resolved`), `service_ids[]`, `team_ids[]`, `user_ids[]` (users currently assigned), `urgencies[]` (`high`, `low`), `since` and `until` in ISO-8601, `date_range=all`, and `incident_key`.
- **Order and paging:** `sort_by` takes `created_at`, `resolved_at` or `urgency` followed by `:asc` or `:desc`. `limit` and `offset` are also accepted.
- **Extra objects:** `include[]` accepts `acknowledgers`, `assignees`, `escalation_policies`, `services`, `teams`, `priorities`, `first_trigger_log_entries` and `conference_bridge`.

When only a total is needed, `GET /incidents/count` applies the same filters and counts the matches.

A single incident comes from `GET /incidents/{id}`. Here `{id}` means the alphanumeric ID that looks like `Q...`, and not the incident's `incident_number`.